**Q: We have two Claude organizations, a main one and a trial. A Slack channel mention returns "Claude isn't available for organizations with restricted compliance settings." Which organization is Claude Tag talking about?**

In a channel, the message is about the Claude organization that the Slack workspace is paired to, so check which of the two that is. If the workspace is paired to the wrong one, an Owner in that organization can revoke the pairing, and you can then pair the workspace to the right one. Revoking deletes the workspace's Claude data, including memory, channel configurations, sessions, and channel routines, and it can't be undone. If the paired organization is the intended one, no setting lifts the restriction.